**Q: Can someone give me the full list of UI elements a Claude Code mod can draw?**

There are twelve, and they group by what you want on screen:

- **Showing text:** `Text`, `Markdown`, and `Link`
- **Showing code and changes:** `Code`
- **Arranging elements:** `Box`
- **Taking input:** `Button`, `Input`, and `Select`
- **Drawing pictures:** `Raster`, `Svg`, `Image`, and `Client`

Start from the job and pick from the matching group. A mod that asks the user to choose something looks at the input group, one that shows a diff uses `Code`, and one that lays several pieces out together wraps them in `Box`. The mod type declarations list every prop that these elements accept.